A city transit office digitizes old ridership graphs and assumes that its most capable model, turned down to think less, is the best bargain. Effort is the Claude Platform setting that trades cost for intelligence, and at the same level the models differ widely.

Anthropic ran Chartography, a 100-question chart-reading benchmark, on Claude Managed Agents at `low` effort:

| Model at `low` | Score | Cost per chart |
| --- | --- | --- |
| Claude Opus 5.5 | 68.7 | about $0.03 USD |
| Claude Fable 5.1 | 62.5 | $0.15 USD |
| Claude Opus 5 | 49 | $0.16 USD |

Costs assume a cached system prompt and tools and exclude sandbox time, and run-to-run spreads reached up to 10 points. Claude Opus 5.5 at `low` is the one to try first for cheap volume. Where accuracy matters more, Claude Fable 5.1 alone at `high`, its default, averaged 80.0 over three runs on October 7, 2026.